A product manager at a travel-booking assistant company wants to spin up a dedicated workspace for a new client as a quick trial, expecting that every setting can be switched off again if the trial ends.

At least one setting can't. Creating a workspace with Enterprise Frontier Safeguards (EFS) on Claude Platform turns on Access Transparency for that workspace, and it stays on permanently. This is one of the changes that EFS brings to a workspace. EFS also has a rule against protected health information. Before creating the workspace linked to the client, whether in the Claude Console or through the Admin API, the team reads what EFS changes and what that rule says, and plans on Access Transparency remaining active for that workspace.